# Comparing the lint, format and test scripts of the Anthropic Python SDK

The `anthropic` package on PyPI is the official Python SDK for the Claude API. Its v1 line, developed in the anthropics/anthropic-sdk-python repository, is built on `httpx2` and requires Python 3.10 or later, as `requires-python` in `pyproject.toml` specifies. Contributors build and check it through four entry points, written together as `./scripts/{bootstrap,format,lint,test}`. The repository's CLAUDE.md says always to use them for formatting, linting and running tests.

Three of the scripts compare as follows:

| Script | What it runs | Notable detail |
| --- | --- | --- |
| `./scripts/lint` | ruff, a dependency-cap check, pyright, mypy and an `import anthropic` smoke test | pyright runs in strict mode |
| `./scripts/format` | `ruff format` and `ruff check --fix` | It also formats the code blocks in `README.md` and `api.md` |
| `./scripts/test` | The test suite | It starts a Steady mock server on port 4010 unless `TEST_API_BASE_URL` is set |

Ruff appears in two of them. In the lint script it is one of five checks, alongside the two type checkers, pyright and mypy. The format script runs it twice, as `ruff format` and then with `--fix`, and extends formatting to two Markdown files.

The test script is also the route for pytest arguments, which are passed through `./scripts/test`. For example, snapshots are refreshed with:

```sh
./scripts/test --inline-snapshot=fix -n0
```

All of the scripts run through `uv`. CLAUDE.md limits direct use of `uv` to two cases: adding a dependency and running an ad hoc script. It says never to call `uv` directly to format, lint or test.